The Claude Fable prompting guides from Anthropic each serve two models: the Fable model in the title and the Claude Mythos model that carries the same version number. "Prompting Claude Fable 5.2" therefore covers Claude Mythos 5.2, "Prompting Claude Fable 5.1" covers Claude Mythos 5.1, and "Prompting Claude Fable 5" covers Claude Mythos 5. A developer on any of these Mythos models reads the matching guide before the general prompting techniques.